`new Anthropic()`, called with no arguments, creates a Claude API client in the TypeScript SDK (`@anthropic-ai/sdk`) and finds its credentials in the environment. It can use the `ANTHROPIC_API_KEY` variable, the `ANTHROPIC_AUTH_TOKEN` variable, or a profile created by `ant auth login`. This default form is the preferred one for local development, where a key should not be hardcoded.

```typescript
import Anthropic from "@anthropic-ai/sdk";

const client = new Anthropic();
```